Linked billing on the Claude Platform (beta) replaces key sharing with a link between organizations: the customer links its Claude Platform organization to a third-party platform, and usage is billed directly to that organization. Because no API key changes hands, the platform has no customer keys to store, encrypt or rotate, and the customer's API keys never leave its organization.